**Where do cache stats show up, including for streamed responses?**

*Using the Python SDK for the Claude API. I want hit and miss numbers for prompt caching.*

Read the `usage` object of the response. When streaming, look at `usage` in the `message_start` event. Three fields describe cache performance: `cache_creation_input_tokens` (tokens written to a new cache entry), `cache_read_input_tokens` (tokens retrieved from the cache) and `input_tokens` (tokens after the last cache breakpoint).

```python
client = anthropic.Anthropic()

response = client.messages.create(
    model="claude-opus-5-6",
    max_tokens=1024,
    cache_control={"type": "ephemeral"},
    system="You review release notes for clarity.",
    messages=[{"role": "user", "content": "Review: Fixed login bug."}],
)
print(response.usage.model_dump_json())
```

If both cache fields are 0, nothing was cached. A prompt as short as this one falls below the 512-token minimum for Claude Opus 5.6.